**What are `workspace` and `platform` doing in this Claude Managed Agents JWT? Is `workspace` something I configured on my end?**

Neither comes from your configuration. Anthropic sets both claims in a workload authorization grant, the short-lived JWT that identifies an agent to your authorization server (beta, available by request), and they describe where the grant originates. `workspace` is the ID of the workspace that the agent's session runs in, and `platform` has the value `managed_agents`:

```json
{
  "workspace": "wrkspc_01JwQvzr7rXLA5AGx3HKfFUJ",
  "platform": "managed_agents"
}
```

When you apply a customer's policy to the calling agent, you can use `workspace` to narrow access rather than admit every agent in the customer's organization.